"How much do we need to load onto the account before the fundraiser?" asks the volunteer who runs a charity auction site. The site will use Claude in Microsoft Foundry to write item descriptions, and he plans to add a script that warns the team when the remaining funds run low.

There is nothing to load and nothing for that script to watch. Claude in Microsoft Foundry measures usage in Claude Consumption Units (CCUs), and CCUs are not prepaid credits. The account holds no CCU balance, and the charity makes no commitment to a certain amount. Usage is metered hourly and invoiced monthly in arrears on the Azure bill through the Azure Marketplace. To keep an eye on spending, he can use Azure Cost Management, which monitors and forecasts costs associated with Claude usage.